# Lax, Strict and Bash Sandbox: Three Claude Code Configurations Compared

The `examples/settings` folder of the anthropics/claude-code repository offers three sample configurations for Claude Code that its README sets side by side: `settings-lax.json`, `settings-strict.json` and `settings-bash-sandbox.json`. All three are community-maintained and may be unsupported or incorrect.

| Restriction | lax | strict | bash-sandbox |
|---|---|---|---|
| Disable `--dangerously-skip-permissions` | yes | yes | no |
| Block plugin marketplaces | yes | yes | no |
| Block user- and project-defined permission `allow` / `ask` / `deny` | no | yes | yes |
| Block user- and project-defined hooks | no | yes | no |
| Deny web fetch and search tools | no | yes | no |
| Bash tool requires approval | no | yes | no |
| Bash tool must run inside a sandbox | no | no | yes |

With two restrictions, `settings-lax.json` turns off the `--dangerously-skip-permissions` flag and blocks plugin marketplaces. Both also appear in `settings-strict.json`, which adds four more and so covers six of the seven rows.

The one row that the strict file leaves empty is the sandbox requirement. Only `settings-bash-sandbox.json` forces the Bash tool into a sandbox. That file shares a single row with the strict file, the block on permission rules defined by users and projects, and it shares none with the lax file. It leaves `--dangerously-skip-permissions` and plugin marketplaces untouched.